Ingrid built a dashboard that displays how Claude is configured in each Slack channel, and it reads everything without trouble. When she adds an off button, every click fails with `api_key_scope_missing`.

That code, which the Claude Tag API (beta, Claude Enterprise plans) reports in `error.details.error_code`, means the key lacks the scope that the request needs. `GET` requests need `read:claude_tag`, while `POST` and `DELETE` requests need `write:claude_tag`. Her button changes `enabled` through `POST /slack_channels/{id}`, so it needs a key with the write scope.

Ingrid can't create that key herself unless she is the organization's primary owner, who makes keys in **Organization settings > API**. A key with `write:claude_tag` can also change credentials and network access and delete a channel's data, so the number of people who hold one should be limited.